**Server-side fallback in self-hosted Claude Managed Agents**

Server-side fallback lets a different Claude model answer a request that a safety classifier has declined. In self-hosted Claude Managed Agents it applies to the `anthropic` inference provider (the Claude API), where the server asks for it by default. Agents that pin the region where inference runs, using `inference_geo`, are the exception: the server does not request fallback for them. The fallback model is picked by Anthropic, and it might be less capable than the model the agent names.